**Design note: a base role plus add-on roles for a Claude Enterprise organization**

**Goal.** Keep access predictable for members set to "Custom," whose features come from the custom roles attached to their groups.

**Structure.** Claude Enterprise custom roles are meant to be layered. A base role covers common features, and extra roles add particular capabilities and admin permissions. Here the base is "Standard Access" (web search and memory) and the add-on is "Developer" (Claude Cowork and Claude Code). A member who holds both through their groups can use all four.

**Capability access for the base role: "Only selected."** The bulk options, "All capabilities" and "All generally available," absorb new capabilities automatically whenever they launch. "Only selected" contains nothing beyond what the admin picked. Since a grant in the base role can't be withdrawn by another role, a fixed list suits it.

**Computer use.** This beta capability, which is rolling out to organizations gradually, lets Claude see the screen and use the apps that the user allows. Any role set to "All capabilities" includes it. A role set to "All generally available" does not, unless that role is left selected when computer use is turned on. Whoever enables computer use should therefore check which roles are selected at that step.

**Model access.** Each role's Models tab determines which models the role can use. The admin may also cap the effort level for each model with a maximum, and may pick a default model and a default effort level for the role. The cap and both defaults are optional, so they can be left unset on either role.